**Q: Checking my read of Canopy's API: you create and list issues under a project's URL, but once an issue exists you address it directly by its own id. Correct?**

Correct. In the endpoint map of the Canopy build plan, part of Anthropic's archived `riv2025-long-horizon-coding-agent-demo` repository, `createIssue` (POST) and `listIssues` (GET) both use `/projects/:id/issues`, and `listIssues` takes `PaginationSchema` as its query. Single-issue operations drop the project from the path: `getIssue`, `updateIssue` and `deleteIssue` use GET, PUT and DELETE at `/issues/:id`.

```typescript
createIssue:    { method: 'POST',   path: '/projects/:id/issues',   body: CreateIssueSchema,    response: IssueSchema },
listIssues:     { method: 'GET',    path: '/projects/:id/issues',   query: PaginationSchema,    response: z.array(IssueSchema) },
getIssue:       { method: 'GET',    path: '/issues/:id',            response: IssueSchema },
```